Uploading an export or pasting notes is enough to run a skill when no CRM, email account, calendar or other tool has been connected. The skill takes what the user supplies and works from it. This applies to every skill, not just some of them, in the sales plugin that Anthropic publishes in its knowledge-work-plugins repository on GitHub.